**Q: I only want the background on similar trials for now, not a whole protocol. What does the clinical-trial-protocol-skill give me for that?**

Choose Research Only Mode. In that mode the clinical-trial-protocol-skill (anthropics/life-sciences) runs just Steps 0-1: collecting the device or drug information, then researching similar trials, FDA guidance and published protocols. After Step 1 completes, the skill tells Claude to read the waypoint files, which are the saved results in the `waypoints/` directory, and generate a formatted markdown summary. That summary is saved to `waypoints/research_summary.md`. Claude is then to display a completion message with the key findings and offer you a choice between continuing with the full protocol and exiting.